Session creation for a museum's exhibit-guide agent began failing right after the developer asked for the guide to keep talking while collection searches run. The Claude Managed Agents API answers with a 400, and `error.details.error_code` is `"async_tools_unsupported"`.

The request included `async_tools={"type": "enabled"}`, which asks for async tools, the feature that lets an agent work on while tool calls are open. This error code means one of the following:

- a model doesn't support async tools
- they aren't offered to the caller
- they aren't offered for the session's configuration

The fix is to create the session again without the field, shown here in Python:

```python
session = client.beta.sessions.create(
    agent=AGENT_ID,
    environment_id=ENVIRONMENT_ID,
)
```

The museum's staff should be told about the fallback, because in this session the guide does nothing else until its tool calls have results.